**Can only some browser members be deferred for tool search?**

No. In the Claude API's browser use tool (`browser_toolset_20260801`), a mix where some enabled members are deferred and others are not breaks the rule that all enabled members resolve to the same value. By default nothing is deferred, so marking just `navigate` and `read_page` would leave the rest out of step. When the optional members `javascript_exec`, `file_upload`, `read_console` and `read_network` stay off, 27 members remain, and each needs the setting. The field in question is `defer_loading`, placed under each member's name in `configs`.